**Naming a caller means declaring it too**

If a custom Claude tool says that code execution may call it, the request's tool list must also contain that code execution tool. For programmatic tool calling in Go, a `Tools` slice therefore has at least two entries: the custom tool with `"code_execution_20260120"` in `AllowedCallers`, and an `anthropic.ToolUnionParam` whose `OfCodeExecutionTool20260120` member points to `CodeExecutionTool20260120Param`.

```go
lookup := &anthropic.ToolParam{
    Name:           "lookup_order",
    InputSchema:    anthropic.ToolInputSchemaParam{Properties: map[string]any{"order_id": map[string]any{"type": "string"}}, Required: []string{"order_id"}},
    AllowedCallers: []string{"code_execution_20260120"},
}
tools := []anthropic.ToolUnionParam{
    {OfTool: lookup},
    {OfCodeExecutionTool20260120: &anthropic.CodeExecutionTool20260120Param{}},
}
```